**Q: Claude Code shows the error below. That's just an expired token, right?**

```text
Please run /login · API Error: 401 Invalid authentication credentials
```

No, expiry isn't the cause of this one. The Claude API recognized the format of your credential but rejected the account or organization behind it. Anthropic returns this message when the credential was recently revoked, when an organization was disabled or removed your access, or when the account itself was deactivated. The rejected credential can be your saved login or an approved `ANTHROPIC_API_KEY`, so run `/status` to see which is active before choosing a fix. If `ANTHROPIC_BASE_URL` points at an LLM gateway, the text after `401` comes from the gateway instead of Anthropic.